**Saving a weather service secret from inside the agent's code**

On its first run, a crop-planning agent stores a weather provider's secret as an `environment_variable` vault credential. The call comes from a `limited` cloud sandbox on Claude Managed Agents (beta, header `managed-agents-2026-04-01`), and it currently succeeds.

It belongs to a group of vault writes that are restricted with 403:

- Creating or updating a vault.
- Creating an `mcp_oauth` or `static_bearer` credential, or updating its `auth`, without a `refresh` block.
- Creating an `environment_variable` credential or updating its `auth`.
- Any other credential create or update, even a change to only `display_name` or `metadata`.

Timing depends on who owns the key. With another organization's key, the 403 reaches sandboxes in stages from December 14, 2026. With the session's organization's key, it starts at a later date. Either way, the developer should move the call out now. (`mcp_oauth` writes with a `refresh` block already fail.)